**Our feature inventory has a single "data eligibility" column. What value goes in the row for Claude's threshold compaction?**

One column won't hold it, because the feature has two statuses that point in opposite directions. Split the row like this:

- Zero data retention: "Eligible," with restrictions that apply to Covered Models.
- HIPAA: "Not eligible."

Both values concern the Claude Messages API endpoint `/v1/messages` when used with `context_management`. Threshold compaction is the beta feature, enabled with the `compact-2026-01-12` header and a `compact_20260112` edit, that summarizes older context once input tokens reach a set threshold. A plain "yes" in your inventory would misstate HIPAA and hide the Covered Models restriction, while a plain "no" would misstate zero data retention.